Moderation code for a hobby forum sends each flagged post to Claude, then scans the reply with a pattern that looks for "keep," "hide" or "escalate." The pattern has gained a new special case almost every week, most recently for replies that mention two of the words.

A regex written to extract a decision from model output is a clear sign that the decision should have been a tool call. Parsing free-form text to recover structured intent means the structure belongs in a schema.

With tool use on the Claude API, the developer defines a moderation tool whose schema has a field for the action and lists it in the `tools` array. When Claude calls the tool, the decision arrives in a `tool_use` block as a JSON object of arguments. The forum's code reads the action, applies it, and confirms in a `tool_result` block.